An evening law student who works days has three cases to read for tomorrow, a property outline several weeks behind, and a professor known for calling on students without warning.

For class preparation, the `law-student` plugin in Anthropic's Claude for Legal provides three agents, each run by a slash command:

```
/law-student:case-brief
/law-student:outline-builder
/law-student:cold-call-prep
```

The first, Case Briefer, briefs a case in the student's preferred format. The second, Outline Builder, builds or extends an outline in the student's format from class notes and the casebook, which suits an outline that already exists but needs the recent weeks added. The third, Cold Call Prep, predicts the professor's questions and drills the student on them before class, so he has practiced answering before he is called on.